`find-stuck-deals` is one of six skills in the Sales Pipeline for GoHighLevel plugin, a MakeBox plugin for Claude. It finds GoHighLevel deals that have been in one stage of the pipeline too long and explains what holds each of them there. Its description says to use it when someone asks what is stuck, stalled, old or forgotten in the pipeline.